Someone with a work or school Microsoft account may try to link it to Claude, never be asked which account to connect, and then see sign-in fail. The thing to verify in that case is the account entered at sign-in, which should be the work or school one. On Team and Enterprise plans no other kind works, because Claude's Microsoft 365 connector supports personal Microsoft accounts only on Free, Pro, Max, and Ultra plans.